**Choosing the login when testing a Linux machine for the Code session sandbox**

An administrator preparing a Linux device or SSH host for Claude Desktop Code sessions should sign in directly as someone who runs sessions, without using root and without reaching that account through `su` or `sudo`. If logins on the machine are mapped to several different SELinux users, one login from each mapping takes a turn. These rules govern the test of whether `bubblewrap`, a package the sandbox needs, is able to start:

```bash
bwrap --unshare-user --unshare-net --dev-bind / / /bin/true
echo $?
```